**`get_weather` and `get_forecast`: Claude picking among tools**

`get_weather` ("Get today's current weather for a city.") and `get_forecast` ("Get the weather forecast for the next few days for a city.") are two example tools, or developer-defined functions, offered together in a Claude API request. Asked about a Denver trip's weather today and over the next few days, `claude-sonnet-5` calls both, sometimes in the same turn and sometimes one after the other. Claude chooses which tools to use, and in what order, by matching the prompt against their descriptions.